Priya manages identity for a software consultancy on a Claude Team plan. She moved a project lead into the directory group meant for admins and left him in the general staff group, yet Claude still lists his old role.

Her organization uses Just-in-time (JIT) provisioning with group mappings, which tie Identity Provider (IdP) groups to roles and seat types in Claude or Claude Console. In this mode, roles and seat types update on the user's next login, so the change appears once the lead logs in again. Belonging to two groups is fine: a user in at least one mapped group is provisioned at login with the highest-permissioned role among their memberships, here Admin over User.

If Priya later took him out of every mapped group, he could not log in, but he would remain in the list until a login attempt or manual removal.